A token discovered in an agent's saved notes is a problem that repeats, since Claude Managed Agents returns stored memories verbatim to later sessions that mount the same memory store (a public beta feature). Getting rid of it means dealing with two things: the file itself and the snapshots recorded when it was changed. The file is a memory (`mem_...`), and it gets deleted. The snapshots are memory versions, and the affected ones get redacted.